**Testing a course reorder before committing**

Shifting a topic to a different week can leave other topics without the groundwork they need, and it helps to see that damage in advance. A macroeconomics teacher could write, "Redraw the map with Money & Banking in Week 4 instead of Week 8. Show me what downstream topics lose a prereq." The new drawing highlights every topic left without a prerequisite. This trial run is a follow-up request to Claude on the syllabus dependency map it already drew in the chat.